**Newbie question. I had a Claude Code conversation going on our remote dev box, and it's saved there. Can I carry on with it in the Claude Desktop app on my laptop, or do I have to start over? We're on Amazon Bedrock.**

You can carry on. On Amazon Bedrock, a Claude Code session that is saved on an SSH host can be picked up and continued in Claude Desktop with `/resume`. The basic requirements are these:

* The host runs Linux or macOS.
* You have Claude Desktop 6.28899.6 or later.
* Your device, the host and the saved session all use Amazon Bedrock.

Your organization's configuration has to meet further conditions too, such as sending requests straight to Amazon Bedrock rather than through a proxy or gateway.